**Why Claude Code usage on Google Cloud is billed at the Opus rate**

Charges at the Claude Opus rate are what to expect when Claude Code runs on the Google managed service with its primary model left unpinned. Google Cloud bills that usage as Agent Platform usage, and a token costs more on Claude Opus models than on Claude Sonnet models. The setting that decides this is the primary model pin, which Claude Code offers in its Google Vertex AI wizard during login or through `/setup-vertex` afterward.